A Claude Messages API call with server-side tools can run for many minutes, so it helps for the read timeout to limit each event and not the whole response. Streaming gives that behavior. The Claude Cookbook's agentic search harness assembles a request from `model`, `max_tokens` (64,000), `tools`, `betas`, `thinking`, `output_config`, `context_management` and `messages`, and sends it through the beta streaming method of the Anthropic Python SDK (version 0.111.0 and up), `client.beta.messages.stream`.

```python
with client.beta.messages.stream(**request) as stream:
    response = stream.get_final_message()
```